`coworkEgressAllowedHosts` entries in third-party (3P) Claude Desktop deployments accepted an optional `:port` suffix from v1.26832.0 (2026-08-06), restricting an allowed host to the named port:

```
internal.corp.com:8443
*.corp.com:8443
```

At release, the suffix applied to the sandbox's web fetch, and shell egress awaited an updated virtual machine image. The Code tab treated a port-scoped entry as its bare host, meaning any port. Entries with no port allow any port, and an invalid entry is dropped on its own with a warning in the logs.